Three skills in Anthropic's ai-governance-legal plugin draw on material the company already has. /vendor-ai-review takes its starting playbook from the contracts signed with AI vendors. /aia-generation uses an earlier AI impact assessment as its template. /policy-monitor relies on the company's AI policy to detect drift between what is written and what is practiced. All three inputs are gathered during setup, where the plugin's cold-start-interview skill in the claude-for-legal repository asks for them as seed documents.